Clearing a plugin installation override leaves no new value to report. In the activity feed of Anthropic's Compliance API (`GET /v1/compliance/activities`), the `plugin_installation_preference_updated` activity for a delete action therefore has a null new value, and only an update fills it in. The new value lives in `installation_preference`, and the field saying what the org admin did is `action`. The two fields look like this for a cleared override:

```json
{"action": "deleted", "installation_preference": null}
```